# `session_revoked` (Claude Compliance API activity type)

`session_revoked` records that a user revoked a specific session. Anthropic's Compliance API returns it from `GET /v1/compliance/activities` as a `SessionRevoked` object, which has an `actor` and the optional fields `type`, `id`, `created_at`, `organization_id` and `organization_uuid`. It is a different activity type from `session_share_revoked`, which records that a session share was revoked and can carry `share_id` and `reason`.